**The Claude API's model list for async compaction**

The Claude API offers background compaction (a summary request that runs while the conversation goes on) in beta for these models:

- Claude Fable 5.2, Fable 5.1, Fable 5
- Claude Mythos 5.2, Mythos 5.1, Mythos 5, Mythos Preview
- Claude Opus 5.6, Opus 5.5, Opus 5, Opus 4.8, Opus 4.7, Opus 4.6
- Claude Sonnet 5.6, Sonnet 5.5, Sonnet 5, Sonnet 4.6
- Claude Haiku 5.5

No other platform includes Claude Mythos Preview for this feature.